**Q: Where does the lead-triage skill in Anthropic's small-business plugin keep its rules for scoring HubSpot leads? I'd like to read them before I trust the rankings.**

They are in a reference file called `hubspot-scoring.md`, in the GitHub repository anthropics/knowledge-work-plugins, at this path:

```
small-business/skills/lead-triage/reference/hubspot-scoring.md
```

That file sets out three things for the lead-triage skill: the HubSpot field names to pull for each lead, the scoring weights that turn those fields into points, and the defaults for the ideal customer profile (ICP), meaning the kind of company that counts as a good fit. The default ICP, used when the business owner hasn't stated one, is any industry with 1–50 employees.